A clinic supervisor contributing to a Claude for Legal plugin wants readers to double-check any computed date or amount. His draft puts a caution in the paragraph introducing the result. The contributing guide in anthropics/claude-for-legal says to place it elsewhere: provenance tags, the bracketed notes that flag where a figure came from or that it needs verifying, attach to numbers, not to paragraphs. Its reason is that tags on surrounding prose get lost, while tags on the load-bearing digit do not. The guide's first example goes next to a date:

```
[model calculation — verify against the notice clause]
```

The second goes on the line where a back-pay number appears:

```
[verify — consult wage-and-hour counsel before asserting or paying]
```

He revises the skill so that each tag sits beside the figure it qualifies.